Standing in PagerDuty's key settings, Aiko, an operations manager, has to choose what kind of key to make so that Claude can look up alerts and the on-call roster for her support staff. She only wants Claude to see things, not change them.

For the Claude Tag PagerDuty connector, the credential to generate is a general-access read-only API key. That covers what the connector is for: reading incidents and on-call schedules in channels where it is on. A read-write key would go further and let Claude acknowledge and resolve incidents, which Aiko does not need.

Creating a general-access key requires the PagerDuty Admin or Account Owner role. PagerDuty's own guide to generating one is at support.pagerduty.com. Aiko then pastes the key into the connector's "Claude's API key" field.